**CopilotKit (AG-UI) quickstart for Claude Managed Agents**

The CopilotKit (AG-UI) quickstart is a runnable personal finance assistant in a CopilotKit chat, built on Claude Managed Agents (beta). It uses the AG-UI adapter for Claude Managed Agents, which maps each chat thread to a managed session (a running agent instance) and streams replies token by token. Custom tools render interactive charts inline in the conversation. The code is in the `anthropics/claude-quickstarts` GitHub repository under `managed-agents/copilot-kit-ag-ui`.